**Q: Honest question from a beginner: should I shrink my images myself, or let Claude handle it and fix up the bounding boxes afterwards?**

Shrinking them yourself is the most reliable route. Work out the size Claude would resize to, which is the largest aspect-preserving size within the model's long-edge and visual-token limits (2576 px and 4784 tokens on Claude 4.7 and later, 1568 px and 1568 tokens on other models). Send the image at that size, and the pixel coordinates Claude returns apply to it as they are.

For example, on a standard-tier (1568) model you would send a 1920x1080 screenshot as 1456x819 and draw boxes straight onto that copy. If you also need marks on the original, scale up: clamp to the resized dimensions, compute `x_original = x * original_width / resized_width`, and do the same for y.